**Code execution happens inside my Messages API call, so EFS covers the container too, right?**

It doesn't. Enterprise Frontier Safeguards (EFS), the beta Zero Data Retention offering for eligible organizations, covers requests to the Messages API in a workspace configured for EFS, whichever model they use. It does not extend to data that Claude Platform features store for their own use, even when the feature runs within a Messages API request.

Code execution containers are one example of data outside EFS. Others are Files API uploads, Batch API results, and Claude Managed Agents sessions. In your case, the Messages API request is covered, while the code execution container that it uses is not.